**Programmatic CMEK setup?**

*We script most of our administration. Is there an API route for registering our encryption key, or is it manual only?*

There is an API route on Claude Platform. Customer-managed encryption keys (CMEK) are keys you create in your own AWS KMS, Google Cloud KMS, or Azure Key Vault for Anthropic to use when encrypting certain data at rest. On Claude Platform, the Admin API can both add such a key and attach it. Review the attach step carefully before your script runs it, because an attached key can't be removed or replaced afterward.